**In the Zoom Video SDK for Windows, `zoom_video_sdk_def.h` is the header for structures and enums, and raw data types are kept somewhere else. Have I got that straight?**

Yes. The partner-built Zoom plugin's Windows reference (anthropics/knowledge-work-plugins) lists these among the core headers:

```cpp
#include "zoom_video_sdk_def.h"              // Structures, enums
#include "zoom_video_sdk_platform.h"         // Platform definitions
#include "zoom_sdk_raw_data_def.h"           // Raw data types
```

Structures and enums live in `zoom_video_sdk_def.h`, platform definitions in `zoom_video_sdk_platform.h`, and raw data types in `zoom_sdk_raw_data_def.h`. Check the last filename when you type it: it starts with `zoom_sdk_` and has no `video` in it, whereas the other two start with `zoom_video_sdk_`.